`earnings-preview-single` is a skill in the partner-built S&P Global plugin, kept in Anthropic's `anthropics/financial-services` GitHub repository under `plugins/partner-built/spglobal/skills/earnings-preview-beta`. It generates a concise equity research earnings preview for one company. The analysis covers the most recent earnings transcript, the competitor landscape, valuation and recent news. The result is a self-contained HTML report that targets 4-5 printed pages.